Rampify's Discovery research, in which Claude answers questions a buyer would ask and Rampify records whether the user's business comes up, has six tools in the plugin's Claude marketplace listing. They are `discovery_submit_prompts`, `discovery_submit_subagent_results`, `discovery_submit_clarify_answers`, `discovery_submit_profile_enrichment`, `discovery_record_filed_spec` and `discovery_record_keywords_derived`.